**Q: I figured the more I write in CLAUDE.md, the better later Claude sessions will do. Doesn't the claude-md-improver skill just add everything it finds?**

It doesn't. The claude-md-improver skill, part of Anthropic's CLAUDE.md Management plugin, follows a document called the CLAUDE.md Update Guidelines, and the core principle there is restrictive: "Only add information that will genuinely help future Claude sessions." The stated reason is that "The context window is precious - every line must earn its place." A statement can be true and still fail that test if a future session gains nothing from it. The guidelines apply the principle by listing kinds of content to add, such as discovered commands, and kinds to leave out, such as generic best practices.